**Which trial design the protocol skill's calculator cannot size**

A trial meant to show that an intervention is not worse than control, known as a non-inferiority trial, cannot be sized by a calculator that accepts no non-inferiority margin. This is why Claude is instructed to skip the calculation script for that design when drafting with the clinical-trial-protocol skill from the anthropics/life-sciences repository. The design may appear in the protocol's Section 4 or in the user's reply, and either one triggers the rule. The instruction sits in Step 4, Clinical Protocol Operations and Statistics, and the script it concerns is `scripts/sample_size_calculator.py`.